Mei never remembers the short codes of her Claude Code jobs, but she does remember that one of them is about refactoring authentication. Looking up the ID every time she wants to check on it has become tedious.

From Claude Code v2.1.290, `claude attach` and `claude logs` can take part of a background session's name in place of its ID:

```bash
claude logs "auth refactor"
```

`claude logs` prints the session's recent output, and `claude attach` opens the session in the current terminal. There is one limit on attaching: `claude attach` opens a session by name only while the session's process is running. If Mei's session has been stopped and she wants to restart it, she has to pass the ID, which is the session's directory name under `~/.claude/jobs/`. Background sessions also appear in agent view, which is in research preview.